**Last block for tools, first text block for replies**

A Claude API response holds a list of content blocks, and Anthropic's Python support chatbot reads that list from two ends. To detect a tool request it checks index `-1` only:

```python
if response_message.content[-1].type == "tool_use":
```

A match means running the requested tool and making a follow-up call. Without a match, the chatbot scans from the front and answers the customer with the earliest text block:

```python
text_block = next(
    (block for block in response_message.content if block.type == "text"), None
)
```

Both checks live in the `process_user_input` method of the `ChatBot` class.